Getting an organization's policy into a Claude Code CI job that authenticates with a Console API key takes one of two routes. One is endpoint-managed settings, meaning a managed settings file placed on the machine where the job runs. The other replaces the key with an OAuth token authorized for the claude.ai Team or Enterprise organization and stored in `CLAUDE_CODE_OAUTH_TOKEN`, after clearing higher-precedence credentials like `ANTHROPIC_API_KEY` from the environment. Bare mode ignores that token variable, so a `--bare` job needs the file. The command that creates the token is `claude setup-token`.